`IZoomVideoSDKRawDataPipe` is the raw video interface of the Zoom Video SDK for Windows, as listed in the Windows API reference of the partner-built Zoom plugin in anthropics/knowledge-work-plugins. It hands the app raw YUV420 frames for custom processing. Calling `subscribe(resolution, delegate)` starts the flow of frames, and `unSubscribe(delegate)` ends it; both return `ZoomVideoSDKErrors`. A third method, `getVideoStatus()`, returns a `ZoomVideoSDKVideoStatus` that shows whether video is on. A participant's pipe comes from the user object:

```cpp
IZoomVideoSDKRawDataPipe* pipe = user->GetVideoPipe();
ZoomVideoSDKVideoStatus status = pipe->getVideoStatus();
```